Months after a colleague left, Tomás inherits a folder of skill test results and needs to learn which skill was tested, when, and how many times. With skill-creator, the plugin in Anthropic's claude-plugins-official repository, Benchmark mode writes `benchmark.json`, and its `metadata` object describes the benchmark run.

Four documented fields answer him. `skill_name` names the skill, `timestamp` says when the benchmark was run, `evals_run` lists eval names or IDs, and `runs_per_configuration` gives the number of runs per config, for example 3. The schema's example adds `skill_path`, `executor_model` and `analyzer_model`:

```json
"metadata": {
  "skill_name": "pdf",
  "skill_path": "/path/to/pdf",
  "executor_model": "claude-sonnet-4-20250514",
  "analyzer_model": "most-capable-model",
  "timestamp": "2026-01-15T10:30:00Z",
  "evals_run": [1, 2, 3],
  "runs_per_configuration": 3
}
```

From a block like this one, Tomás would learn that the `pdf` skill ran evals 1, 2 and 3, three times per configuration.